Keeping every tool inside the access rights that the connected user already has is how one billing plugin for Claude says it bounds its actions. The connection itself is made through OAuth, and the permissions are scoped. This access model is described in the Claude marketplace listing for BillingMart's MCP server.